An SSH remote session can move permanently from an organization's launcher to the remote host's AWS or Google sign-in, outside any sandbox that the launcher set up. The move happens when the user selects **Continue without launcher** in Claude Desktop 18.57950.1 or later. The situation arises while `claudeCodeProcessWrapperEnabled` is on and the host's managed settings, which once named the launcher that started the session, no longer name any launcher. Claude Desktop then shows `Continue without your organization’s launcher?` in place of "This session needs your organization's launcher".